**Getting `EnterWorktree` and `ExitWorktree` back in Claude Code**

Bringing back Claude's two worktree tools, `EnterWorktree` and `ExitWorktree`, means clearing the settings key that disables them, `permissions.blockWritesOutsideWorkingDirectories`. Delete it from each file in which it's set, not just one, and restart Claude Code afterward. When the key comes from managed settings, the question of changing that policy goes to your administrator. To learn which setting sources the session loaded in the first place, run `/status` inside it.